**Testing history edits against Claude Haiku 5.5**

A developer who edits an earlier message, resends the conversation with its thinking blocks, and sees no 400 error hasn't shown that the edit is safe. Changing an earlier message, `tools` or the `system` prompt invalidates a Claude Haiku 5.5 thinking block, and an error is only one of the possible outcomes. Both the error case and the no-error case need handling. The test that such a request fails is the prefix check on thinking blocks.